Per-token output combined with tool calls, in an application that is not using the Anthropic Python SDK's tool runner, calls for a loop written by hand. One iteration covers one Claude turn: it opens a stream with the tools and history, consumes events with `for event in stream`, and collects the complete message inside the same `with` block. Repeated under `while True`, this is the manual streaming tool loop.

```python
with client.messages.stream(model="claude-opus-5-6", max_tokens=64000,
                            tools=tools, messages=messages) as stream:
    for event in stream:
        print(event.type)
    response = stream.get_final_message()
```